**Radius tokens in Claude's MCP App style variables**

Radius tokens provide border radius values to MCP Apps, the interactive interfaces shown within Claude's conversations. The host client supplies six of them as CSS custom properties:

| Token | Value |
| :- | :- |
| `border-radius-xs` | `4px` |
| `border-radius-sm` | `6px` |
| `border-radius-md` | `8px` |
| `border-radius-lg` | `10px` |
| `border-radius-xl` | `12px` |
| `border-radius-full` | `9999px` |

From `xs` to `xl`, each step adds 2px. The `full` token stands apart from that scale with a far larger value.